**`--model`, `--max-tokens` and `--message` for a regional Bedrock call in `ant`**

These three flags of `ant messages create` describe a request to Claude on Amazon Bedrock (`bedrock-runtime`). `--model us.anthropic.claude-opus-5-6` names the model, and its `us.` prefix selects the US regional (CRIS) endpoint. `--max-tokens 1024` sets `max_tokens`, and `--message` supplies the user turn. The AWS region is not among the flags in this command: the environment variable `ANTHROPIC_BEDROCK_REGION` sets it.

```bash
ANTHROPIC_BEDROCK_REGION=us-west-2 ant messages create \
  --model us.anthropic.claude-opus-5-6 \
  --max-tokens 1024 \
  --message '{role: user, content: "Hello, world"}'
```